**Worked Example: A Financially Focused Management Meeting**

Suppose an associate is meeting a target company's management on the financial workstream and uses `dd-meeting-prep`, a skill in the private-equity plugin of Anthropic's anthropics/financial-services repository. The associate reports that margin figures in the CIM (confidential information memorandum) differ from those in the data room.

**Questions.** The skill's Financial Deep-Dive group supplies four topics. Management is asked to walk through the margin bridge, meaning what has changed and why; to identify one-time or non-recurring items; to explain maintenance versus growth capex (capital expenditure); and to describe working capital seasonality. The Forward Look group adds next year's budget or plan, the assumptions management is most and least confident in, and what would need to go right or wrong to significantly beat or miss plan.

**Benchmarks.** For each key topic Claude is told to provide industry growth rates and margin profiles, CIM or data room points warranting follow-up, and discrepancies between data sources to clarify. The margin mismatch belongs in that last category. Comparable company metrics are included if a comps analysis exists in the session.

**Red flags.** The mismatch also counts as an inconsistency in the CIM or financials. Based on what is known, Claude would likewise flag customer concentration or churn signals, management team gaps or recent departures, unusual accounting treatments, and missing data room items.

**Document.** Everything lands on one page with six parts: logistics, the top 3 objectives, the prioritized question list grouped by topic with must-asks starred, benchmarks, red flags, and follow-up items to request after the meeting.